A travel planning assistant continues each customer's conversation on a message thread in the Claude API. Its developer assumed that once a backup model took over, it would keep answering that customer, and that every backup model listed would get a try.

Neither assumption is safe on a thread. Server-side fallback (beta, header `server-side-fallback-2026-07-01`) retries a refused request on another model, but on a message thread the API might skip a fallback model.

The other behavior she expected is sticky routing, which sends later requests in a conversation straight to the fallback model that answered. A request that continues a message thread never starts sticky routing and never uses it. Her assistant should read who answered from each response: the top-level `model` names the model that produced the returned message, and a `fallback_message` entry in `usage.iterations` shows that a fallback model ran.